A single prompt template powers a carpentry-school app's geometry helper on both Claude Sonnet 4.6 and Claude Opus 5. It ends by telling the model to recheck its roof-angle arithmetic, and the developer notices that the Claude Opus 5 calls cost more tokens than expected.

That closing line is a self-check instruction, of the form "Before you finish, verify your answer against [test criteria]." On Claude Sonnet 4.6 it is worth keeping, since appending it reliably catches errors, especially in coding and math.

Claude Opus 5 is the exception. It verifies its work well without being told, and such instructions can cause over-verification, which adds tokens and latency. The template should be split so the Claude Sonnet 4.6 prompt retains the line, with the app's real criteria filled in, and the Claude Opus 5 prompt has it removed.